**Tracing two values: where the Domain and the Token end up in an MCP tunnel deployment**

Every MCP tunnel on Claude Platform (a research preview feature for connecting Claude to a private MCP server) shows a Domain and a Token in its **Connection** section in the Claude Console. The Docker Compose quickstart exports them as `TUNNEL_DOMAIN` (shaped like `abcd1234.tunnel.anthropic.com`) and `TUNNEL_TOKEN` (shaped like `eyJ...`, visible after clicking the eye icon). The two then take separate paths.

*The Domain's first stop is the server certificate.* The proxy container's certificate, `data/tls.crt`, uses an RSA 2048 key in `data/tls.key`, has the subject `CN=${TUNNEL_DOMAIN}`, and is signed for 90 days by a certificate authority that the developer controls. On macOS or Linux, its extension file names the domain twice, once as a wildcard:

```bash
cat > data/tls.ext <<EOF
subjectAltName = DNS:${TUNNEL_DOMAIN},DNS:*.${TUNNEL_DOMAIN}
authorityKeyIdentifier = keyid,issuer
extendedKeyUsage = serverAuth
EOF
```

After signing, the macOS/Linux steps run `chmod 644 data/tls.key`.

*The second stop is the proxy configuration:*

```bash
cat > config/mcp-proxy.yaml <<EOF
listen_addr: ":8080"
tunnel_domain: ${TUNNEL_DOMAIN}
tls:
  cert_file: /data/tls.crt
  key_file: /data/tls.key
routes:
  echo: http://hello-mcp:9000
EOF
```

The route ties the name `echo` to the sample server, which Claude reaches at `https://echo.<your-tunnel-domain>/mcp`.

*The Token goes to `cloudflared`,* the other container in the tunnel stack. Its Compose service lists `TUNNEL_TOKEN` under `environment` with no value, taking it from the environment. That service uses the `cloudflare/cloudflared` image pinned by digest, sets `network_mode: "service:mcp-proxy"`, and runs `tunnel --no-autoupdate run --url http://localhost:8080`, whose port matches the proxy's `listen_addr`.